An engineering manager at a logistics software vendor is planning the quarter. The vendor serves Claude to its freight customers through a route-planning assistant and wants to offer them added safeguards. The manager's draft plan lists the organization-level preparation as a recurring chore with no clear scope.

For a company that serves Claude to its own customers, Enterprise Frontier Safeguards (EFS), a beta offering, has an organization setup with three parts: terms, a bucket, and workspaces. That setup is done once, so the plan can treat it as a single task. The "Set up your organization" guide covers it at https://platform.claude.com/docs/en/manage-claude/enterprise-frontier-safeguards/platforms-set-up.

Staff use of Claude is handled in a separate internal organization, which can get EFS under the same EFS terms. A company that doesn't serve Claude to customers should follow "Set up Enterprise Frontier Safeguards on Claude Platform" instead.